`get_weather` is the tool in this Anthropic Python SDK example of thinking with tool use on the Claude API. Both calls send the same `model`, `max_tokens`, `thinking` and `tools`. Claude Opus 5.6 calls the tool in the first response and might think first. The answer is printed from the `text` blocks of `continuation.content`.

```python
import anthropic

client = anthropic.Anthropic()

weather_tool = {
    "name": "get_weather",
    "description": "Get the current weather for a location.",
    "input_schema": {
        "type": "object",
        "properties": {"location": {"type": "string", "description": "The city name."}},
        "required": ["location"],
    },
}
question = {"role": "user", "content": "What's the weather in Paris?"}

response = client.messages.create(
    model="claude-opus-5-6",
    max_tokens=16000,
    thinking={"type": "adaptive", "display": "summarized"},
    tools=[weather_tool],
    messages=[question],
)

tool_results = [
    {"type": "tool_result", "tool_use_id": block.id, "content": "Current temperature: 72°F"}
    for block in response.content
    if block.type == "tool_use"
]

continuation = client.messages.create(
    model="claude-opus-5-6",
    max_tokens=16000,
    thinking={"type": "adaptive", "display": "summarized"},
    tools=[weather_tool],
    messages=[
        question,
        {"role": "assistant", "content": response.content},
        {"role": "user", "content": tool_results},
    ],
)

for block in continuation.content:
    if block.type == "text":
        print(block.text)
```